Interleaved thinking means that Claude thinks after tool results, and under extended thinking on the Claude API it requires the `interleaved-thinking-2025-05-14` beta. Extended thinking is the deprecated fixed-budget setting (`budget_tokens`) for earlier models such as `claude-opus-4-5-20251101`. A request without the beta gets a single round of thinking, at the start of the turn. The beta works only on certain models, which Anthropic's extended thinking reference lists under interleaving by model. Claude Opus 4.6 ignores it and needs adaptive thinking instead.